Deleting duplicate rows, filling in empty cells and writing over original values are all treated as destructive changes to a spreadsheet. Claude is instructed to get the user's confirmation before it carries out any of them. The instruction belongs to clean-data-xls, a skill for cleaning messy spreadsheet data that Anthropic publishes in its anthropics/financial-services repository on GitHub.